# Code review: an unattended Managed Agents job in PHP

A pull request adds a scheduled job that runs a general-purpose agent on Claude Managed Agents through the PHP SDK (1.0.0 or later). No person follows these runs. The agent is built like this:

```php
$agent = $client->beta->agents->create(
    name: 'Coding Assistant',
    model: 'claude-opus-5-6',
    system: 'You are a helpful coding assistant.',
    tools: [
        BetaManagedAgentsAgentToolset20260401Params::with(
            defaultConfig: BetaManagedAgentsAgentToolsetDefaultConfigParams::with(
                permissionPolicy: BetaManagedAgentsAutoPolicy::with(),
            ),
            configs: [
                BetaManagedAgentsWebFetchToolConfigParams::with(enabled: true),
                BetaManagedAgentsWebSearchToolConfigParams::with(enabled: true),
            ],
        ),
    ],
);
```

The author notes that the event loop replies `allow` whenever a tool call pauses for a decision.

**Structure: approved.** The named arguments are right, and the toolset belongs in `tools` with `defaultConfig` for the default and `configs` for per-tool settings. Make sure the five `BetaManagedAgents...` classes are imported from `Anthropic\Beta\Agents`. The returned `$agent` provides the `id` and `version` that sessions reference.

**Web tools: change requested.** Nothing in the job's description calls for web access, and a general-purpose agent is the case where `web_fetch` and `web_search` stay off. Both configs should read `enabled: false`.

**Approvals: change requested.** With the `auto` policy, a call can pause for approval. Approving every paused call is never acceptable, and since these runs are unwatched, the loop should send `deny`.

**Placement: change requested.** Agents are persistent. Move the create call into setup, store the agent ID, and have the job do only the second step, `$client->beta->sessions->create()`.